**A colleague swears her work in Claude Desktop finished on a different model than it started on, and she never saw a prompt about it. Can that really happen?**

Yes. In Claude Desktop on third-party (3P) 20.10192.0 or later, the app can continue work on another model from the list that your administrator configured, and it doesn't ask the user before switching. This can happen when a model is overloaded, when it fails, or when it has left the list.

The reach differs by cause. Overloads and failures trigger a switch for scheduled task runs, project chats, and the other chats and tasks of a project that has a project chat. A model leaving the list affects chats, tasks, scheduled tasks, projects, and Code sessions.